Garden center staff photograph handwritten plant labels, and an inventory service on a Claude 5.5 or earlier model returns species, pot size and price in a fixed JSON shape. The developer set `fallbacks: "default"` and refers to the model by an alias, and now worries that a request could land on a newer model whose schema handling differs.

For requests that use structured outputs, where a JSON schema constrains Claude's response, neither setting crosses that line. A model alias keeps a schema-carrying request off models later than Claude 5.5, and so does the server-side fallback value `fallbacks: "default"`. The request reaches a later model only when that model is written out in `model` or in a `fallbacks` entry. Unless the garden center's code names a later model, the label requests stay among Claude Mythos Preview and models numbered 5.5 or lower.